Before reusing a thinking configuration with a different Claude model, confirm that the new model accepts the same thinking type, since not every model takes every value. There's no need to find out through a failed Claude API request. Look the model up in the Models API and read the accepted values from this field:

```text
capabilities.thinking.types
```